The following `ant` CLI command signs in to a Claude Console organization with the `org:admin` scope, and it has a side effect:

```bash
ant auth login --profile admin --admin
```

It makes `admin` the CLI's active profile. Your other shells use the active profile too, so clients in them that rely on it, such as the `ant` CLI, can run as an admin until you switch back.